Screen sharing in a Zoom meeting produces one webhook event at its beginning and another at its end. The opening event has two key payload fields, `participant` and `sharing_details`, and is named `meeting.sharing_started`. The closing event has `participant` as its only listed key field and is named `meeting.sharing_ended`. Both entries are part of the meeting event reference in the "Meeting Details with Event Subscription" guide of the partner-built Zoom plugin for Claude.